Detectors in the anthropics/healthcare fraud-detection skill depend on column names, so Claude must never rename or drop a column of the canonical schema while onboarding a payer. Adding is allowed. A useful field that is missing, `drg`, `taxonomy_code` or `place_of_service` for example, is proposed as `ALTER TABLE … ADD COLUMN …`, appended with a comment to `claims-schema.sql`, and recorded in `mapping.md`. The LOAD-CLAIMS guide titles this rule "Schema extension (additive only)".